To get somewhere to deploy Claude on Microsoft Foundry, start by finding an Azure region that offers your chosen Claude model. You need a Foundry resource, the holder of security and billing settings, in such a region. There are three ways to end up with one: reuse a resource you already have, create one directly, or create a Foundry project and let it produce the resource. The starting point for this work is the Foundry portal (https://ai.azure.com/).